Turning down a member's pending request for more usage changes data, so a read-only key is not enough: the Enterprise Admin API key must carry the `write:spend_limits` scope. In the Spend Limits API, available to Claude Enterprise organizations and not Claude Console ones, the request's `slir_` ID goes into `POST /v1/organizations/spend_limit_increase_requests/{id}/deny`. The Python SDK names the method `deny`, and the example adds `suppress_notification=True` so that the member does not get Anthropic's default email.

```python
import anthropic

client = anthropic.Anthropic()
denied = client.beta.organization.spend_limits.increase_requests.deny(
    "slir_01AbCdEfGhIjKlMnOpQrSt", suppress_notification=True
)
print(f"status: {denied.status}")
```